Ten minutes after adding a TXT record at her DNS provider, the developer of a podcast-summary app has clicked **Check** a dozen times and still sees **Not proven**. She is afraid that closing the window will force her to start over with a different value.

In the Claude Console's domain check for a Linked billing app (Claude Platform OAuth beta), a lingering **Not proven** means that the DNS change hasn't taken effect yet, which can take up to 48 hours. She can close the dialog box and return later.

How she resumes depends on what she was doing. If she was publishing, she starts publishing again. If she was changing a live app, she repeats the same edit. The Console hands back the same record until it expires, so the entry she already added doesn't need replacing.